**Q: Mocking the Claude API vault delete call for tests. Status code and sample body?**

A successful call to the beta Delete a Vault endpoint, `DELETE /v1/vaults/{vault_id}`, answers with HTTP 200 and a JSON body like this:

```json
{
  "id": "vlt_011CZkZDLs7fYzm1hXNPeRjv",
  "type": "vault_deleted",
  "vault_id": "vlt_011CZkZDLs7fYzm1hXNPeRjv"
}
```

This is a `BetaManagedAgentsDeletedVault` object. To keep your mock faithful, set `type` to `"vault_deleted"` and give `id` and `vault_id` the same `vlt_...` value, since the two always match. Have the code under test read `vault_id`, because `id` is deprecated.